Catching critical issues before release, and getting suggested changes to the people who should review them, is the job of an automated review step that checks code against a company's vetted technical and compliance frameworks. Dr. Thomas Kelly, co-founder and CEO of Heidi, said his company runs such reviews ahead of shipping anything. Anthropic's "Claude Code guide for startups," dated August 20, 2026, cites Heidi as a case of Claude Code reviewing code in addition to generating it.